To show a user which integrations have been proven and which have not, Claude is told to use three marks during setup of the litigation-legal plugin. A successful response to a simple MCP tool call like a list or search earns ✓, meaning connected and tested; configuration by itself never does. When there is no way to probe the connector, the mark is ⚪, meaning configured but not verified, accompanied by a one-line how-to. A missing connector gets ✗, along with the manual fallback and connection instructions. The rule comes from the `/cold-start-interview` skill in anthropics/claude-for-legal.